**Can an Inference hooks policy tell which Claude product a request came from? I'd like different rules per app.**

It can, through the `source` object in the prompt frame, the JSON body that Anthropic sends your AI security server before inference starts. Inference hooks are available only to Claude Enterprise organizations. The object says where the request came from using two fields: `application` names the Claude product, and `client` names the kind of app. An example looks like this:

```json
{
  "application": "claude-ai",
  "client": "web"
}
```

Key a rule on `application` when the product matters, on `client` when the kind of app matters, or on both together.